**Pointing a self-hosted sandbox deployment at a custom endpoint**

Switching from `https://api.anthropic.com` to a custom API base URL requires changing a single value, the base URL stored in one Kubernetes Secret. The dispatcher (the pod that hands sessions to sandboxes), the sandbox image and the Helm chart are the same in both cases. This holds for the self-hosted sandboxes of Claude Managed Agents, whose code lives under `sandboxes/` in the anthropics/anthropic-cli repository.